**Q: Did Claude Code get some way to respond to things happening on MCP servers? When was that announced?**

Yes. The Claude changelog entry dated December 15, 2026 announced that MCP events were in beta in Claude Code. MCP stands for Model Context Protocol, and the entry described the feature as a test of a way for Claude Code to react to events coming from MCP servers. Anthropic wrote, "We're testing a way for Claude Code to react to events from MCP servers, and we'd like your feedback." The entry carried a Beta label, and the beta was opt-in on the Pro, Max and Ultra plans.